Hundreds more options exist than the examples Anthropic displays for Claude API developers. Someone who has browsed those example remote MCP servers, the third-party servers that Claude connects to through the MCP connector API, and wants a broader choice of services and tools can continue the search on GitHub. The place to look is https://github.com/modelcontextprotocol/servers.